An exportable, structured table of people or companies can be produced in Claude Code or Cowork by narrowing a search on criteria such as title, seniority, department, industry, company size and location, with further filters available. In the RocketReach plugin from the Claude marketplace, the component that does this filtering and returns the table is named build-list.